The computing is done, and a computational chemist has to decide what to hand to the colleagues who will make the proteins and test them. Her designs came from Binder Gauntlet, the miniprotein binder-design skill in anthropics/life-sciences, and its guide lists the package. The team that runs expression and binding assays gets the surviving panel, the report, the validation dossier, the models and the controls.

Two experimental controls go with it. The dossier names a binding-dead mutant for each lead, and that mutant serves as the assay's specificity control. The target's natural partner serves as a positive control. The guide says a yes or no binding readout is the first result that means anything, since a confident prediction does not prove that a design binds. A qualified protein scientist decides what goes to the bench.